A freelance web developer has asked Claude Code to refactor a client's checkout flow and wants to see each step as it happens in a second terminal window. Anthropic's December 11, 2025 article on configuring Claude Code hooks describes a way to do this with no extra setup, because Claude Code already logs everything to transcript files. A transcript is a JSONL file containing the full session history, including tool calls and responses. She follows it live with:

```bash
tail -f /path/to/transcript.jsonl | jq .
```

The path is a placeholder. To find the real one, she can use the `transcript_path` field that every hook receives. A hook is a shell command that runs automatically on a session event, and the article suggests a SessionStart hook that appends each transcript's location to `~/.claude/sessions.log`.